A photography studio's album builder counts background tasks in flight and lowers the count when each one reports that it has finished. After clients discard an album midway, the counter stays too high for good.

Those tasks are workflow runs inside a session of Claude Managed Agents (beta). Deleting a session with open runs might return a 400 error or might succeed. After a successful delete, no `workflow_run` event reports the end of the session's runs, so the listener waits for something that never arrives. Archiving with a run open might also return a 400 error, and an archive that succeeds ends the run.

The builder can clear its count when the delete succeeds. The cleaner order is to end the runs first, by waiting or by sending a `user.message` asking the agent to stop them, and to delete at `idle`.